**Briefing: the reference files behind the math-olympiad skill**

The math-olympiad skill solves competition math problems and then subjects the proofs to adversarial verification. It is found in Anthropic's claude-plugins-official GitHub repository at `plugins/math-olympiad/skills/math-olympiad/SKILL.md`, and it points to four key reference files.

| File | Contents |
| --- | --- |
| `references/verifier_patterns.md` | The 12 adversarial checks |
| `references/adversarial_prompts.md` | Ready-to-use verifier prompts |
| `references/presentation_prompts.md` | Beautification prompts and a LaTeX template |
| `references/model_tier_defaults.md` | Per-model configuration |

Two of the four files support verification. The skill's verifiers make pattern-specific attacks, which means that they test a proof for a named kind of error. A verifier asks whether the proof makes "the #40 mistake" or "the #4 mistake", and does not ask the open question "is this correct?" The skill's reasoning is that a specific check beats a generic one. To structure the attack, the verifier works from a 7-category refutation taxonomy as a checklist.

The third file belongs to a later stage, the presentation pass. The skill keeps correctness apart from elegance, so this stage begins only after correctness is established. A fresh presentation agent receives the verified proof and looks for the cleanest way to state it, asking for example which lemmas should be inlined and whether anything is overkill. Its output is a LaTeX-formatted proof.

The fourth file holds the full details of the defaults for each model tier, which cover the number of solvers, the number of verification passes, the point of abstention and the presentation effort.